"There's a new actor in your code base, but the fundamentals seem to apply equally well." The remark sums up advice to CTOs and VPs of engineering working with AI agents: keep the earlier engineering practices, and do not neglect test automation, verification or standardization, even though these might look different now. It came from Spotify's Niklas Gustavsson in his Office Hours interview with Boris Cherny, and he noted that this was at least the case in Spotify's environment.